# Troubleshooting: Claude Tag and Sentry

**Symptom: you are unsure whether the Sentry connector is working.**
Test it in a channel where the connector is on. Open a new thread and send this message:

```text
@Claude what can you access from this channel?
```

A live connector puts Sentry in the list that comes back. Both conditions of the test matter: the thread should be new, and the channel must be one where the connector is on.

**Symptom: Claude uses Sentry in fresh threads but not in one that was already running.**
Threads started after the connector was added pick it up with no extra step. An existing thread is different: ask Claude to use the service by name, for example by writing "use Sentry" in your request to `@Claude`.

**Symptom: the connector is saved, but Claude does not seem to know how to call Sentry's API.**
Check for the Sentry plugin from Anthropic's plugin marketplace, which is meant to be paired with the connector and gives Claude that knowledge. The connect form may offer a box to include the plugin, and that box should stay selected. If the form made no such offer, add the plugin on the **Skills and plugins** tab of the Claude Tag settings.

**Symptom: your organization hosts Sentry itself.**
Look at the connector's **Allowed websites** value. The form presets it to `sentry.io`, whereas self-hosted Sentry needs your own hostname. Confirm too that **Claude's auth token** holds the API key from Sentry.